Responsibility for compaction in the tool runner shifted from client to server between versions 0.x and 1.x of the `anthropic` Python SDK. A single argument, `compaction_control`, used to configure it and no longer exists. Porting the call takes a beta name plus a list of edits, supplied through `betas` and `context_management`.

```python
# 0.x
runner = client.beta.messages.tool_runner(..., compaction_control={"enabled": True, "context_token_threshold": 100_000})

# 1.x
runner = client.beta.messages.tool_runner(
    ...,
    betas=["compact-2026-01-12"],
    context_management={"edits": [{"type": "compact_20260112", "trigger": {"type": "input_tokens", "value": 100_000}}]},
)
```